**Three responses, and which one makes the loop pause**

Compare three Messages API responses that an async tool loop might receive:

1. `wait` alone, with no background work under way. The reply goes out immediately.
2. `wait` together with `list_packages`, during a background test run. Both are answered immediately, since pausing would keep the package list from Claude.
3. `wait` alone, during a background test run. The loop withholds its answer for now.

Only the third response meets both requirements, nothing but `wait` and a call still running. Leaving the call unanswered in that case is called holding the wait call.